A historian wants Claude to help classify thousands of nineteenth-century shipping records through the API. A colleague in computer science mentioned that Anthropic gives researchers free credits, so he is about to fill in the application.

His project falls outside what those credits cover. Anthropic's External Researcher Access Program provides free API credits only for AI safety and alignment topics that Anthropic considers high priority. It currently does not extend them to other fields of research. The reason is sustainability: the program is free and high in volume, so Anthropic concentrates its resources on those specific areas. Priority matters within the field too, since the credits target the safety and alignment topics Anthropic ranks highly.

The historian can still do the work. Researchers in every discipline are welcome to purchase API credits, and creating a Claude Console account gives immediate API access without contacting Anthropic first.